**Teleport's branch requirement**

`claude --teleport` continues a Claude Code cloud session in your terminal, and to check out the session's branch it needs that branch to have been pushed to the remote. If the command prints `was not checked out`, take two steps in order. First stop any commands Claude is still running in your checkout. Then run the git commands that it prints, in your own terminal.